An adoption rate of 100% and daily active usage of 80% are two headline figures in one of Anthropic's Claude Enterprise case studies. The first means that every one of the company's 150+ employees adopted Claude, and the second measures use on a daily basis. Both numbers describe Chronograph, the private equity portfolio monitoring and analytics platform.